Priya is designing a small dashboard that shows teammates the outcome of each trial upload of their zipped plugin collection, and she needs to know which values come back so she can lay out the columns.

The data comes from Validate Plugin Marketplace Archive (`POST /v1/organizations/plugin_marketplaces/validate_archive`) in the Plugins API. A 200 response is a JSON report with nine top-level fields: `commit_sha`, `manifest_error`, `manifest_error_code`, `plugin_errors`, `plugin_warnings`, `ref`, `total_plugin_count`, `type` and `valid`. The `type` is always `"plugin_marketplace_validation_report"`. For an uploaded archive, `ref` is null, and `commit_sha` is the unverified commit recorded in the archive's comment, or null.

The report is not a stored object and cannot be retrieved afterwards, so her dashboard has to keep its own copy. The Plugins API is for Claude Enterprise organizations only, excluding those with HIPAA readiness enabled; Claude Platform (Claude Console) organizations cannot use it.